**Two benefits of synthetic test cases**

Synthetic test cases, as described in the Claude Cookbook notebook "Generate synthetic test data for your prompt template" (August 16, 2024), are values that Claude generates to fill a prompt template's placeholders. The notebook credits them with two benefits:

1. **Prompt evaluation:** running the test cases shows how Claude performs on realistic examples.
2. **Prompt improvement with multishot examples:** the generated inputs help build the input/output pairs that are given to Claude as examples.